Configuration that stores one model ID per platform needs only two distinct strings for Claude Opus 5.6. The plain string `claude-opus-5-6` covers five platforms: Claude Platform on AWS, the Claude API, Microsoft Foundry, Claude Models on Google Cloud (Google managed) and Claude Models on Google Cloud (Anthropic managed). The remaining entry is `global.anthropic.claude-opus-5-6`, which belongs to Amazon Bedrock (bedrock-runtime). Claude Platform on AWS and Amazon Bedrock are separate entries, and only Bedrock uses the longer ID.